Moving traffic to a new range on the IP allowlist, with the Claude Admin API (beta), takes four steps and keeps both ranges listed until the end. First, add the new range and leave the old one in place. Second, wait about 15 minutes and confirm that the apps and traffic being moved work from the new range. Third, move the traffic. Fourth, remove the old range with a request sent from an address that stays on the list. The allowlist endpoints follow a change within seconds, so calling them successfully proves nothing about step two.